**Getting past a failed Claude Code install by running the installer again**

A second run of the installer clears one Claude Code install failure even for someone who requests an older version, because the `install` command that the script executes always comes from the latest release. Use `curl -fsSL https://claude.ai/install.sh | bash` on macOS or Linux and `irm https://claude.ai/install.ps1 | iex` in Windows PowerShell. The failure in question is the error containing `Raw mode is not supported`. It persists for piped installs where an organization's startup configuration waits for the server-managed settings fetch, such as with `forceRemoteSettingsRefresh`.